Most of the time, a hotel front-desk agent accepts updated instructions without complaint. The rejections happen only when it is waiting for the hotel's own code to return a room-availability lookup.

In Claude Managed Agents (beta), that wait is an idle session whose stop reason is `requires_action`. In this state, a `system.message` event, which adds system-level context on models that support it, must trail a tool result event in the same request. Put the tool result first in the `events` list and the `system.message` after it. Sent alone, or paired with a `user.message`, the system message is rejected until the pending tool events are resolved.

One exception covers sessions with async tools, where the agent calls its tools from scripts that it writes. Such a session can accept a `user.message` followed by a `system.message` while in this state.